**Design note: load handling for a JSON extraction service on Claude Sonnet 5.6**

Our service sends product descriptions to Claude Sonnet 5.6 and requests JSON that matches an output schema. It runs on the Claude API today, and a deployment on Amazon Bedrock or Vertex AI is planned. This note records how the service treats capacity errors.

**Schemas.** On Claude Sonnet 5.6 and Claude Opus 5.6, an organization has a limited share of time for compiling JSON output schemas. Exhausting it on the Claude API yields a 429 whose error code is `schema_compilation_rate_limit_exceeded`. Sending fewer different schemas is one remedy and retrying later is the other, so we keep one schema for all product categories and reschedule failed items.

**Platform difference.** Amazon Bedrock and Vertex AI report that exhaustion as a 529. Alerting that looks only for a 429 would miss it there, so the handler for those platforms counts schema compilation as a possible cause of any 529.

**Send rate.** One schema is weaker protection on those two platforms, where the limit is more likely to be reached even with a single schema. The same holds with HIPAA readiness or a customer-managed encryption key. The remedy in these setups is sending more slowly, so the send rate is configurable per platform.

**General overload.** For a 529 `overloaded_error`, the options beyond retrying are request queuing, spreading requests over time and switching models. We adopt a queue, distribute bulk imports across the day, and will evaluate Haiku as a fallback because it is often less loaded.